**Troubleshooting: the agent recalls a wrong preference, or none at all**

*Applies to:* memory stores in Claude Managed Agents (public beta, API subject to change), using the Anthropic Python SDK. A memory store is the persistent directory of files that an agent reads and writes under `/mnt/memory/`.

**Symptom 1: a returning customer is treated as new.** Check the `resources` list passed when the new session was created. Memory carries over when that brand new session attaches the same store that the earlier one used. For a picture of working behavior, consider the Claude Cookbook shopping assistant of April 24, 2026, whose default model was `claude-sonnet-4-6`. The returning customer stated no preferences, yet the agent first read `/mnt/memory/shopper-preferences/` and then suggested earth-tone, vegan-leather bags under $200.

**Symptom 2: the agent remembers something incorrect.** Start by reading what the store holds now. Passing `view="full"` includes file content:

```python
page = client.beta.memory_stores.memories.list(store.id, view="full")
for memory in page.data:
    if memory.type == "memory":
        print(memory.path, memory.content)
```

Next, find out where the error entered. Each write to a store is kept as an immutable version, along with the session responsible for it, which makes the history auditable. Review it with `client.beta.memory_stores.memory_versions.list(...)`.

Finally, repair the file. The method for correcting a memory that the agent got wrong is `client.beta.memory_stores.memories.update(...)`. Your application has full read and write access to the files the agent uses, so a human reviewer's fix goes into the store that later sessions attach.